A data analyst who dabbles in TypeScript got a key and a name from her Azure administrator so that she can summarize survey answers with Claude. The key's purpose is clear, but she isn't sure where the name goes.

If that name is her Foundry resource name, it belongs in the `resource` option of the `AnthropicFoundry` constructor. The class comes from the Anthropic SDK for Microsoft Foundry (`@anthropic-ai/foundry-sdk`), which accesses the Claude API via Microsoft Azure AI Foundry.

```ts
import { AnthropicFoundry } from '@anthropic-ai/foundry-sdk';

const client = new AnthropicFoundry({
  apiKey: process.env.ANTHROPIC_FOUNDRY_API_KEY,
  resource: 'example-resource', // your Foundry resource name
});
```

Here `example-resource` is a placeholder for her own name. Should her team later move to Azure AD (Microsoft Entra) authentication, `resource` stays: it is passed alongside `azureADTokenProvider` just as it is passed alongside `apiKey`.